**Why one teammate can't get Claude to wait for server notifications**

Two engineers share a project. Lena's Claude Code session reacts to finished builds, while Omar's can't, and their team lead wants a checklist to compare the setups.

The feature is MCP events, a public beta in Claude Code v2.1.345 or later, in which Claude subscribes to an event from a connected MCP (Model Context Protocol) server. Besides a supported server, subscribing needs:

- **Account**: a claude.ai sign-in on a Pro, Max, or Ultra plan
- **Session**: local, interactive, in a terminal, with Code Mode off
- **Connection**: no LLM gateway, and feature-flag fetching on
- **Model**: one that supports auto mode

The permission mode matters too. Claude can't subscribe in some modes, such as `bypassPermissions` and `dontAsk`. If Omar routes traffic through an LLM gateway or runs in `dontAsk`, either one explains the difference.